**Worked example: a status question in the enterprise-search plugin**

Suppose a user asks for the status of the API migration. Under the search-strategy skill in Anthropic's enterprise-search plugin, this is a Status query.

The connected tracker, written as the placeholder `~~project tracker`, receives a task search. Status queries add `completed: false`:

```
text: "API migration"
workspace: [workspace_id]
completed: false
```

A "my tasks" query would add `assignee_any: "me"`. If the user supplied `after:2025-01-01`, the tracker form would be `modified_on_after: "2025-01-01"`. Likewise, `from:sarah` maps to `assignee_any` or `created_by_any`, and `type:milestone` to `resource_subtype: "milestone"`.

For `~~chat`, the connected chat tool, `after:`, `before:` and `in:` need no change, and `from:sarah` is kept or written as `from:<@USERID>`. Limiting results to threads turns `type:thread` into `is:thread`, and limiting them to files turns `type:file` into `has:file`.

Scoring then uses the Status weights: freshness 0.4, completeness 0.3, keyword match 0.2 and authority 0.1. The authority order for status questions is task tracker > recent chat > status docs > email updates.

Other questions about the same migration would be ranked differently. A Decision query weights keyword match and freshness at 0.3 each and authority and completeness at 0.2 each. For decision or "what happened" questions, authority runs meeting notes > thread conclusions > email confirmations > chat messages. A Document query gives keyword match 0.4, authority 0.3, freshness 0.2 and completeness 0.1. A Factual query gives authority 0.4, keyword match 0.3, completeness 0.2 and freshness 0.1, and factual or policy questions rank wiki/official docs > shared documents > email announcements > chat messages.